**Q: Copy-paste snippet wanted: PHP client for the Claude API that adds a workspace ID header unless the request has one already.**

This uses a middleware from the Claude API PHP SDK, meant for a key that isn't scoped to one workspace:

```php
use Anthropic\Client;
use Psr\Http\Message\RequestInterface;
use Psr\Http\Message\ResponseInterface;

$workspaceMiddleware = function (RequestInterface $request, callable $next): ResponseInterface {
    if (!$request->hasHeader('anthropic-workspace-id')) {
        $request = $request->withHeader('anthropic-workspace-id', 'wrkspc_...');
    }

    return $next($request);
};

$client = new Client(requestOptions: ['middleware' => [$workspaceMiddleware]]);
```

Swap `'wrkspc_...'` for your workspace ID. The `hasHeader()` check leaves a request untouched when it already carries `anthropic-workspace-id`; otherwise `withHeader()` adds it. The closure then hands the request to `$next` and returns the response. The `'middleware'` option takes an array, so the closure is wrapped in brackets.